After a small refactor, a subtitle-translation service in Python stops honoring the larger trace size limit in its deployment. `ANTHROPIC_OPEN_TELEMETRY_TRACES_MAX_CONTENT_BYTES` is still set, yet it has no effect. The refactor added one line:

```python
client = Anthropic(
    open_telemetry={"tracer_provider": provider, "traces": {"content_mode": "content"}}
)
```

In the Anthropic SDK, passing `open_telemetry` to the client overrides that option's environment variables as a whole, nested keys included. Code and environment are not merged key by key. Because `traces.max_content_bytes` is missing from the dictionary, it falls back to its default of 0.75 MB per span (trace record), even though its variable is set.

The developer fixes this by adding every setting he needs to the option in code. The same rule holds for `openTelemetry` in TypeScript, Java and PHP, `OpenTelemetry` in C#, `option.With…()` in Go and `.open_telemetry()` in Rust.